A developer who wants Claude's help with DevExtreme may need it for starting an app, for the data layer, for themes or for a single component. The first three needs match skills for App Setup, DataSource and Theming. Component work matches skills for DataGrid, Scheduler, Form, Chat, Button, SelectBox, DateBox, CheckBox, NumberBox, TextBox and TextArea. All of these come in one Claude marketplace plugin from DevExpress, called Dx Devextreme.